**Logging memory reads and writes from a session's events**

A dashboard that tracks what a Claude Managed Agents agent reads from or saves to memory can rely on normal tool events. On the Claude API, a memory store (beta, text documents persisting across sessions) is just a sandbox directory handled by the standard agent toolset. Don't assume that directory exists on Amazon Bedrock, where service-run memory tools provide access instead. For the mounted case, the events to watch in the stream are `agent.tool_use` and `agent.tool_result`, emitted for the tool that performed the operation.